A chat user who answers after 20 minutes returns to find a default 5-minute Claude prompt cache entry expired. The same happens when an agent's side-task, or a long generation, puts more than 5 minutes between two reads of the prefix. These start-to-start gaps of 5 to 60 minutes are the only range in which a 2× cache write earns back its cost. The option that charges that price and bridges such gaps is the 1-hour TTL (time-to-live), set with `"ttl": "1h"` in `cache_control`.